**`iss` and `aud` both line up, yet our AKS pod still gets `Authentication failed` from the Claude API token exchange. What's left?**

Two other causes are common with Entra Workload Identity. One is a federation rule matching a claim the token lacks, which never passes; `azp` against a v1.0 token, which carries `appid`, is the typical case. The other is lifetime. A tenant token-lifetime policy or Continuous Access Evaluation (CAE) can extend the `client_credentials` token past 7,500 seconds, the limit the Connect workload wizard sets on the issuer. If `exp` minus `iat` exceeds that, raise `max_jwt_lifetime_seconds` on the **Issuers** tab of the Claude Console's Workload identity page. A higher limit also keeps a leaked Entra token exchangeable for longer.